**Can I mix my own skill with Anthropic's `xlsx` skill in one agent file?** *I thought `ant apply` accepted nothing but file paths as references.*

Paths are one of several forms, and they mix freely:

```yaml
skills:
  - ../skills/pr-summary
  - {type: anthropic, skill_id: xlsx}
```

A relative path points at another resource in the project, and `ant apply` fills in the real ID. For a resource that your files don't manage, write its ID (`agent_...`, `skill_...`). Other values, like the `xlsx` object above, go to the Claude API exactly as written.

Paths work inside objects too. In this deployment entry, the path is resolved and `access` is kept:

```yaml
resources:
  - path: ../memory_stores/review-notes.yaml
    access: read_write
```